**A pending copyright application is not a registration**

Having applied to register a copyright does not count as registration for purposes of suing in US federal court, because the registration must actually have issued. That rule comes from the 2019 decision in *Fourth Estate Public Benefit Corp. v. Wall-Street.com, LLC*, 586 U.S. 296. The underlying statute is 17 U.S.C. § 411, under which an infringement action cannot be filed without registration or preregistration. Anthropic's `/ip-legal:infringement-triage` skill (claude-for-legal repository) relies on this point when it has Claude mark an unregistered work as facing a practical bar to filing.